The microsoft-ads-conversion-qa skill in Automations.app's Microsoft Ads Optimizer plugin audits how conversions are tracked in Microsoft Ads. Its audit covers Universal Event Tracking (UET), conversion goals, the Microsoft Click ID (MSCLKID), CAPI, and whether the account is ready for offline conversions.